# Briefing: OAuth Troubleshooting in the Zoom Plugin for Claude

The Zoom plugin is a partner-built Claude plugin in Anthropic's knowledge-work-plugins GitHub repository, intended for planning, building and debugging Zoom integrations. Among its files is a short troubleshooting page for OAuth, the authorization flow in which a user consents to an app's access and the app then obtains a token. The page is located at `partner-built/zoom-plugin/skills/oauth/troubleshooting/common-errors.md` and is titled "Common Errors."

**Error codes.** The page gives 4700-4741 as the range of common Zoom OAuth error codes. It does not explain the codes one by one. For the details of a specific error, it directs the reader to the plugin's `references/oauth-errors.md` file, which it describes as the complete error reference.

**Two endpoints.** According to the page, each of two steps in Zoom OAuth has its own URL:

| Step | Endpoint |
|---|---|
| User consent | `https://zoom.us/oauth/authorize` |
| Token exchange | `https://zoom.us/oauth/token` |

**A frequent mistake.** Both URLs appear under the heading "High-Frequency Endpoint Mistake," which singles out calling the wrong endpoint as an error that comes up often. The page names two symptoms: a token call that returns HTML, and a token call that returns a 404. Either result is treated as a reason to check which endpoint the integration is calling. The address that the page supplies for token exchange is the full URL, `https://zoom.us/oauth/token`.